**Where seat maps, timed holds and itemized prices appear in anthropics/commerce-agents**

A ticket buyer may want to see the room, learn what the all-in price is made of, and have tickets set aside on a timer kept by the server before checkout is staged. In the GitHub repository anthropics/commerce-agents, those tasks belong to one surface, which also carries the waitlist, the wallet and transfers on its page: the storefront of the entertainment demo, ACME Tickets.